**A custom tool result that your code didn't send**

An error result for a custom tool call can come from the server rather than from your code. In Claude Managed Agents (beta) with async tools, that is how a close is recorded. Replying afterward has no effect on the call, even if the thread briefly runs and then idles. The record is a `user.custom_tool_result` event for custom tools, `agent.mcp_tool_result` for MCP tools, or `agent.tool_result` for built-in tools, each with `is_error` equal to `true` (`isError` in Java and PHP, `IsError` in C# and Go).